Kenji maintains a small library and would like Claude Code to stop handing code searches and planning to its two dedicated built-in helpers. Repeating that request at the start of every conversation has become tiresome.

The helpers are the built-in Explore and Plan subagents, and `CLAUDE_CODE_DISABLE_EXPLORE_PLAN_AGENTS` turns them off when set to `1`. It requires Claude Code v2.1.198 or later. Claude then explores with its search tools or with the general-purpose subagent, so delegation does not disappear entirely. On Windows PowerShell, Kenji runs:

```powershell
$env:CLAUDE_CODE_DISABLE_EXPLORE_PLAN_AGENTS = "1"
claude
```

A different variable covers the wider goal. To remove every built-in subagent type in the Agent SDK or in non-interactive mode, use `CLAUDE_AGENT_SDK_DISABLE_BUILTIN_AGENTS` instead.